Source code and non-English text are where a borrowed tokenizer misses Claude's token count by the widest margin, and even typical text comes out about 15-20% short. A developer who measures a code file or a non-English document this way ends up with a number well below the true one. The tokenizer behind this undercount is `tiktoken`, which belongs to OpenAI and should not be used for Claude. Accurate figures come from the Claude API's `count_tokens` endpoint at `POST /v1/messages/count_tokens`.